Running `/fast` again in Claude Code to disable fast mode leaves the current model in place. Fast mode is the high-speed, higher-cost configuration for supported Opus and Fable models, and turning it off changes the speed without changing the model. For example, if Claude Code moved you to Opus 5.5 when you enabled fast mode on the Anthropic API, you are still on Opus 5.5 afterwards. Use `/model` to pick a different one.